**Q: Do I have to tell Claude Code which tool to use every time, and what sort of tools are we talking about anyway?**

A tool is a capability that Claude Code can execute to move a task forward. A file-reading tool and a web search tool are two examples, and there are any number of other capabilities besides those. You don't need to spell out each call, because Claude Code uses semantic understanding, meaning its grasp of what the task and its material mean, to determine when a tool should be called. The same understanding guides how it uses the output that the tool returns. You can still steer or interrupt it at any point while it works.